The Claude Academy course "Introduction to Evals" has two intended outcomes. Learners should leave able to choose a model and a prompt from evidence, and able to keep checking after launch. The evidence comes from an eval, which is a test on the learner's own cases that yields a number to decide from. The goal therefore covers both the choice itself and the period once the prompt has launched.